# Design Note: What an MCP Interest Group Shares With a Working Group, and What It Skips

Model Context Protocol Interest Groups (IGs) exist to discuss problems and gather requirements, while Working Groups (WGs) ship SEPs, implementations and code. SEP-2149, a Final process proposal created 2025-01-15 and kept as a historical record of the accepted design, governs both kinds in one framework. The reasoning is that the two share operational needs despite their different purposes.

**Common ground.** Both group types need leadership, meeting requirements, communication channels and escalation paths. Both charters therefore include Operations, which documents the group's current meeting approach and leaves meeting requirements and channels to the governance rules. To show what an entry looks like, the SEP offers a 60-minute Working Session held weekly or biweekly for technical discussion and proposal review, plus 30-minute Office Hours once a month for open Q&A with newcomers and observers. No fixed cadence is required, and an IG in early exploration may meet monthly or work mostly asynchronously.

**Lighter load for IGs.** Three obligations do not apply to an IG. It has no formal decision authority, it does no deliverables tracking, and it files no quarterly reports.

**A different kind of scope.** Because an IG's product is discussion, its In Scope list has two components: the topic areas it will discuss and the types of output it will generate. Problem statements, use cases and recommendations are the outputs the template names. The SEP's sample Enterprise IG fits this shape, exploring the challenges of deploying MCP in enterprise environments and collecting use cases and requirements to inform future specification work.